**I added a rule to my CLAUDE.md while Claude Code was running, and Claude isn't following it. Did I also just pay for a cache rebuild?**

You didn't pay for a rebuild, and the reason also explains why the rule isn't active. Claude Code reads the project-root and user-level CLAUDE.md files when the session starts and keeps them in memory. A mid-session edit leaves the request unchanged, so the cached prefix (the already processed start of the request) stays intact. To load the new contents, run `/clear` or `/compact`, or restart Claude Code. Nested CLAUDE.md files in subdirectories follow different timing, since they load on demand later.